**What Claude does for a launch**

During a launch, someone has to watch the tracker and the channels, figure out why items are stuck, locate what is missing, and get decisions in front of the one person who can make them. Claude can own that work as an ongoing job in Claude Tag. Other good candidates share the same trait of needing upkeep over time, for example a resource people rely on or a stream of decisions.